**What does `rbac_group` mean on a Claude Enterprise spend limit row, and what else can show up there?**

It is one value of the `source` field, which appears on each member's effective spend limit row in the Spend Limits API and names the level the limit resolved from. The values are `user` (a per-user override), `seat_tier`, `rbac_group` (a group limit) and `organization` (the organization-wide default). Scope types are an open set, so code should fall through on an unknown value rather than fail. In Python:

```python
LABELS = {
    "user": "per-user override",
    "seat_tier": "seat tier",
    "rbac_group": "group",
    "organization": "organization default",
}

def describe(source_type):
    return LABELS.get(source_type, "other")
```